How many responses come back when a Claude API request is refused, retried on one listed model, refused again and then answered by a third? One. A request with up to three entries in its `fallbacks` list can run several attempts, each starting from the original request plus its own entry, yet the API hands back a single response for the call. This is how server-side fallback behaves, a beta feature triggered only by safety classifier refusals.